A newsletter publisher notices one of its agents editing subscriber lists in a loop and wants it cut off from the tool server. The administrator blocks the account, yet a couple of minutes later another edit goes through.

With self-hosted Claude Managed Agents and a Keycloak realm accepting the deployment's workload authorization grants, each agent and subagent has its own Keycloak user. To stop an agent, disable each user that the deployment's operator names.

The late edit fits the token window: a token already issued can work for 5 more minutes. The exception is an MCP server that introspects the token each time. Introspection needs a second client in the realm, with **Client authentication** on and **Standard Token Exchange** off. Each client scope also needs a second **Audience** mapper with that client in **Included Client Audience**.